Directing spend on frontier models toward the work that gains the most from them is the benefit Anthropic claims for a Claude Enterprise feature that can replace certain model controls. The controls it can stand in for include a smaller default model for everyone and restricted access to frontier models. Anthropic is explicit that the feature is not built to be cheaper than those measures. It is the model router, introduced in beta on December 14, 2026 as Auto.